A wine shop's pairing assistant started giving thin answers. Its searches now surface pages from a single vineyard site, and in a test setup they surface nothing whatsoever.

Both symptoms come from `limited` networking, the deny-by-default policy for Claude Managed Agents environments. Under it, `web_search` leaves out any result whose host `allowed_hosts` does not match. The production environment lists one vineyard, so only that vineyard's results survive. The test environment lists no hosts, and in that state `web_search` returns no search result and `web_fetch` returns no page.

For broader answers, the developer names each useful wine site in `allowed_hosts` and repeats it in the tool's `allowed_domains`. Setting `allow_package_managers` or `allow_mcp_servers` to `true` will not help, because those flags add no hosts for the web tools. Every host added to `allowed_hosts` is also exposed to the sandbox.